Developers who want Claude to explain implementation choices and codebase patterns as part of its responses can get that behavior from a marketplace plugin. An output style called "Explanatory" once provided this kind of educational commentary, but that style is deprecated. Its functionality has been recreated as a plugin listed in the Claude marketplace, and the plugin carries the name Explanatory Output Style.